**Compaction summaries were cumulative**

Compaction summaries replace the conversation history each time `compaction_control` triggers on `client.beta.messages.tool_runner` (Anthropic Python SDK 0.74.1 or later). In the five-ticket support run of the Claude Cookbook tutorial dated November 24, 2025, they built on each other. The second summary carried forward the task overview and the records of TICKET-1 and TICKET-2 from the first, then added TICKET-3, TICKET-4 and the in-progress TICKET-5. The tutorial demonstrates SDK-based compaction, and server-side compaction is recommended for Opus 4.6.